Two engineers at a property-management startup disagree about which Claude model should triage tenant repair requests. One always reaches for the priciest option, and the other for the cheapest.

Choosing the right Claude model means weighing three things: capabilities, speed and cost. Base prices per million input and output tokens, with latency relative to the current lineup, are:

- Claude Fable 5.2: $8 / $40, moderate latency.
- Claude Opus 5.6: $4 / $20, moderate latency.
- Claude Sonnet 5.6: $2 / $10, fast.
- Claude Haiku 5.5: from $0.10 / $0.50, fastest.

On capabilities, Claude Opus 5.6 is built for long-running agentic coding and knowledge work and is the model to start with for most workloads. Actual latency depends on prompt length, output length and thinking effort. Guidance on the trade-off is at https://platform.claude.com/docs/en/about-claude/models/choosing-a-model.